**Q: I saw that the `Task` tool was renamed to `Agent`. So is `TaskStartedMessage` in the Python Agent SDK a leftover name that only fires for subagents?**

It is neither a leftover nor limited to subagents. The "Task" in this class name is unrelated to the `Task`-to-`Agent` tool rename. The Python Agent SDK (`claude-agent-sdk`) emits `TaskStartedMessage`, a subclass of `SystemMessage`, when a background task starts.

A background task is anything tracked outside the main turn. Examples include a backgrounded Bash command, a Monitor watch, a subagent spawned via the Agent tool, and a remote agent. Subagents are only one of those cases, so a handler for `TaskStartedMessage` shouldn't assume that every started task is a subagent.